**Lab notebook: how far prompt caching stretches the Start tier**

*Setup.* Our catalog assistant sends the Claude Messages API 10,000 input tokens per request. About 8,000 of them repeat each time: the system prompt, tool definitions, and a large product document. We are on the Start usage tier and track requests (RPM), input tokens (ITPM), and output tokens (OTPM) per minute.

*Start tier limits.*

- Claude Opus 5.6/5.5, Sonnet 5.6/5.5, and Haiku 5.5: 4,000 RPM, 2,000,000 ITPM, 400,000 OTPM.
- Claude Opus 5, Opus 4.x, Sonnet 5, Sonnet 4.6, and Haiku 4.5: 1,000 RPM, with the same token limits.
- Claude Fable 5.2, and separately the Fable 5.1/Fable 5 pair: 4,000 RPM, 500,000 ITPM, 100,000 OTPM.

*Calculation 1, no caching, Claude Haiku 5.5.* All 10,000 tokens count, so 2,000,000 ITPM allows 200 requests a minute.

*Calculation 2, 80 percent cache hit rate.* The default ITPM limit ignores `cache_read_input_tokens`. It counts `input_tokens` (text after the last cache breakpoint) and `cache_creation_input_tokens` (cache writes). With 2,000 counted tokens per request, 1,000 requests fit. That is 10,000,000 total input tokens a minute, 2M uncached plus 8M cached, under an unchanged limit.

*Calculation 3, other models.* Claude Haiku 4.5 reaches its 1,000 RPM ceiling at that same point. Claude Fable 5.2 fits 250 such requests into 500,000 ITPM.

*Cost note.* The 8M cached tokens still appear on the bill. They are charged at the cache read rate, a fraction of the base input price that differs by model.

*Next steps.* Conversation history also repeats, so it is the next thing to cache. We will watch the cache hit rate on the Usage page of the Claude Console (`platform.claude.com/spending/api-usage`) and adjust from there.